# Worked example: putting Claude Opus versions on one cost index

Relative figures are easier to compare on a shared scale. Set Claude Opus 4.8's cost per solved task to 100, using Anthropic's 478-problem subset of the SWE-bench Pro coding benchmark, priced as a customer is billed.

| Configuration | Reported result | Index |
| --- | --- | --- |
| Claude Opus 4.7, defaults | Same share solved as Opus 4.8, which costs 14% less per solved task | about 116 (100 ÷ 0.86) |
| Claude Opus 4.8, defaults | Baseline | 100 |
| Claude Opus 5, default effort | 12 more points of tasks solved, 21% more per solved task | 121 |
| Claude Opus 5, `low` effort | Beats Opus 4.8's default for about 30% of its cost per solved task | about 30 |

The index column is arithmetic on the reported percentages. It shows that the effort setting decides what the move to Claude Opus 5 means: higher accuracy at a premium at the default, or a score above Claude Opus 4.8's at a much lower cost at `low`.

Precision is limited by the run counts. Anthropic's upgrade ladder counts all models over the same 478 problems at shipped defaults, with one run per model in most cases. Claude Opus 4.7 and Claude Opus 4.8 are single runs. Two runs back Claude Opus 5, Claude Opus 5.5, Claude Sonnet 5 and Claude Sonnet 5.5, and three back Claude Fable 5.

Extending the index to later models also requires new prices. Claude Opus 5.5 charges less per token than Claude Opus 5, and the largest cut is on cache reads, the charge for prompt content served from the prompt cache. In the frontier tier, most of Claude Fable 5.1's saving in the same upgrade comparison comes from a lower cache-read price.